Pleading with particularity under CPLR 3016(b), and scienter as its own distinct element, are what set a New York fraud claim apart. In California the pattern instruction CACI 1900 supplies 5 elements, with reliance described as "justifiable", while Delaware's 5 elements rest on *Stephenson v. Capano Dev.*, 462 A.2d 1069 (Del. 1983). All three are measured against a baseline of 9 elements that is often condensed to 5. This summary of fraud formulations belongs to the civil mode of the `claim-chart` skill in Anthropic's claude-for-legal litigation-legal plugin.